Fatima is dissolving a small helper that looks up parcel locations for a courier's support assistant. After she strips out its greeting and moves its one rule into code, the prompt has nothing left, and she wonders whether she should invent some instructions to fill a skill file.

She should not, according to the fold step of Anthropic's single-agent-loop-kit (`skill/steps/03-fold.md`). In a fold, a subagent's prompt is sorted line by line, and only procedure and domain knowledge go into the skill body, the instructions the main agent loads on demand. If nothing is left for the skill body, there is no skill.

The kit notes that a thin subagent often turns into tools alone, and it calls that "a good result." Fatima gives the main agent the lookup tool, removes the helper's route from the router, and writes no skill for it.